**Q: We're rolling out Claude Desktop against our own inference provider. I was told we have to set up MDM profiles or a bootstrap server first. Is that still true?**

Not if you use the Enterprise Admin Console. For Claude Desktop on third-party (3P), the console lets administrators edit the configuration in a browser, with no MDM profile and no bootstrap server required. The configuration lives in your organization's settings on claude.ai, which Anthropic hosts. Each user signs in with their work account, and the app downloads the settings that apply to them. MDM profiles and bootstrap servers belong to the other deployment style, configuration on the device. If a device already carries an MDM profile, though, that profile can still decide some settings or keep the device off the console.